**Twilio plugin for Claude: which tools does it add?**

It adds two. The Twilio plugin's listing on the Claude marketplace (claude.com/marketplace/plugins/twilio) shows them under its Tools heading as `twilio__search` and `twilio__retrieve`. Each name has a double underscore between `twilio` and the verb. The plugin as a whole brings Twilio's docs and API specs into Claude and Claude Code, and the listing says Claude finds the right API, parameters and code samples across 1,800+ endpoints. No sign-in is needed to use the plugin, and it only reads documentation.